"It's the box on the left. No, the other left." Marcus runs the help desk for a community college's enrollment office, and he hears calls like this every day. Students cannot explain what they see, and the registration form is long.

The customer support co-browsing guide in the Zoom plugin (`partner-built/zoom-plugin` in the GitHub repository anthropics/knowledge-work-plugins) describes this same problem: customers struggle to describe issues or complete complex forms, which leads to long support calls and high frustration.

The guide's solution is to implement the Zoom Cobrowse SDK. Co-browsing means collaborative browsing, and the SDK lets support agents view and assist customers' browsers in real time, so the agent sees the form rather than relying on a spoken description of it. The guide adds that this comes with privacy controls for sensitive data.